For $125 per month billed monthly, or $100 per month under a newly introduced annual discount, a team could get the higher-usage seat on Anthropic's plan for teams as of January 28, 2026. Taking the annual discount lowered the monthly figure by $25. These prices applied to premium seats on the Claude Team plan, as Anthropic announced them on that date.